After weeks of waiting, Omar's water utility received twenty more seats in Claude for Government. He assumed everyone who had been stuck without access would be picked up. Seven were, and five were not.

That split follows the rule for **Unassigned** users, meaning people in the organization who have no seat and therefore no model access. Adding more seats later automatically seats only the Unassigned users who are in a directory group mapped to a seat tier. If the seven are in mapped groups and the five are not, the result is what Claude for Government is designed to do. The remaining five need a person to act. Omar, as an organization owner, can choose a tier for each of them, and a tenant administrator can do the same from the organization's admin view.